**Q: I'm new to Zoom apps and setting up OAuth at the user level. There's some redirect address I have to put in my config. What should the variable be called, and where in Zoom do I look it up?**

Name it `ZOOM_REDIRECT_URI`. The Zoom plugin in the anthropics/knowledge-work-plugins repository (a partner-built Claude plugin for planning, building and debugging Zoom integrations) keeps an environment variables hub that maps common `.env` keys to Zoom products. According to that hub, `ZOOM_REDIRECT_URI` is used for user-level OAuth apps, and its value is found in Zoom Marketplace under the OAuth redirect/allow list.

```
ZOOM_REDIRECT_URI=your_redirect_uri
```

Further OAuth details are kept in the plugin's `oauth` skill, in its own `references/environment-variables.md` file.